An IT director hears that staff want to build their own tools with an AI agent and asks where those apps would be hosted, where the data would live and who would set it all up. For Replit's Agent 4, the Claude-powered agent that builds applications, the answer is Google Cloud's Agent Platform stack, which stands behind every session. According to Anthropic's Replit case study, the stack provides instant deployment to Cloud Run, Cloud SQL databases that are provisioned automatically, BigQuery integration for analytics and global delivery through Google's CDN (content delivery network). The case study adds that the platform's security infrastructure lets Agent 4 handle sensitive codebases and credentials for enterprise customers.